**Sharper tool names and descriptions**

Sharpening tool names and writing non-overlapping tool descriptions is the recommended fix when Claude calls the wrong tools on the Claude API. Each name should make its tool's job clear, and no two descriptions should cover the same ground. The change is made in the tool definitions themselves, which are already rendered into every request, so it typically clears up the confusion without costing extra tokens. The alternative to avoid is a tool recap, meaning a prose restatement of the available tools in the system prompt, since that only makes the prefix longer.